**404 from the installation settings call on a Plugin that one of our members owns. The ID is right. Why?**

That 404 is the expected result. Installation settings, which say which members a Plugin is for, belong to organization-owned Plugins. A member-owned Plugin has shares instead. For that reason, the Plugins API path `GET /v1/organizations/plugins/{plugin_id}/installation_settings` responds with 404 when `plugin_id` points to a member-owned Plugin. It does not return an empty list. If your script loops over a mix of Plugins in a Claude Enterprise organization, send this request only for the organization-owned ones, or expect the 404 for those that members own.